**Q: I've mostly moved away from Node. My side projects use Bun and Deno, and one is built on Nitro. Am I shut out of Anthropic's TypeScript library for Claude?**

All three are supported runtimes for the Anthropic SDK for TypeScript (`@anthropic-ai/sdk`), which gives server-side TypeScript or JavaScript applications access to the Claude API. Each has a minimum version:

- Deno: v1.28.0 or higher
- Bun: 1.0 or later
- Nitro: v2.6 or greater

Compare your installed versions against those numbers. A Bun release from before 1.0, a Deno older than v1.28.0 or a Nitro below v2.6 is outside the supported range. Node.js remains an option as well, at 20 LTS or later and only for versions that haven't reached end of life.